# Troubleshooting: `claude_code.user_prompt` data looks wrong in an OpenTelemetry backend

These entries apply to Claude Code's OpenTelemetry event export, specifically the `claude_code.user_prompt` event logged when a prompt is submitted.

## Rows repeat after joining on `prompt.id`

**Cause.** `prompt.id` links the events produced while a prompt is processed, but it is not unique among `user_prompt` events. When Claude Code takes a prompt from the queue during a turn, for example a message queued while Claude runs tool calls, it logs a `user_prompt` event with `delivery.mode` set to `"mid_turn"`. That event reuses the running turn's `prompt.id`, so the join repeats the turn's rows for each `mid_turn` event.

**Fix.** Join only `user_prompt` events that have no `delivery.mode` attribute. The attribute is left unset when the prompt started a turn. It requires Claude Code v2.1.324 or later.

## The prompt content is redacted

**Cause.** Redaction is the default for the `prompt` attribute.

**Fix.** Opt in before starting Claude Code:

```bash
export OTEL_LOG_USER_PROMPTS=1
claude
```

If `OTEL_LOG_ASSISTANT_RESPONSES` is unset, this also turns on export of response text.

## Prompt logging is on, but the string is missing

**Cause.** Some backends store dotted attribute names as nested objects. Such a backend reads `prompt.id` as a field `id` inside an object named `prompt`, and it can lose the prompt string that was sent under the name `prompt`.

**Fix.** Query `prompt_text` on that backend. It holds the same value as `prompt` and is redacted under the same `OTEL_LOG_USER_PROMPTS` gate, so it shows content only while that variable is on. Claude Code v2.1.287 or later emits it.